**Which pricing row wins when two could apply**

A model ID in Claude Code can qualify for two sets of custom rates: a broad row keyed by a built-in model's ID, which spans that model's snapshots and provider IDs, and a row whose key equals the ID letter for letter. The exact key takes priority. Keys that Claude Code doesn't use for a built-in model, a gateway model alias for instance, are narrow and cover only the single ID they spell. Both rules govern the `overrides` map of `modelPricing`, a managed setting that requires v2.1.242 or later.